`Multi_Document_Agents.ipynb` helps developers build an efficient RAG pipeline for a large number of documents, where RAG means retrieval-augmented generation. The notebook is fifth in the list of six cookbooks in the `third_party/LlamaIndex` folder of the Claude Cookbooks repository, `anthropics/claude-cookbooks`. Those cookbooks are for building LLM applications using Anthropic and LlamaIndex, a data framework for LLM-based applications that benefit from context augmentation.